Under its Organization heading, the `component-patterns.md` reference in the plugin-dev plugin's plugin-structure skill (repository anthropics/claude-plugins-official) recommends three habits for Claude Code plugins. The first is "Start simple": use a flat structure and reorganize when needed. A flat structure puts items in a single directory, for example one `commands/` folder holding `build.md`, `test.md` and `deploy.md`. The second is to keep related components together. The third is to separate concerns, which means not mixing unrelated functionality.